While comparing traffic between two test runs, a QA engineer named Sofia spots an extra request. In the first run the MCP Inspector issues a `GET` right after connecting, although she called no tool. In the second run it is missing.

The difference is the protocol era. The first run was a legacy Streamable HTTP connection, using MCP as it was before the 2026-07-28 revision. After `initialize`, a legacy connection opens a standalone `GET` notification stream, whose job is to carry notifications that do not belong to any request. The second run was a modern (2026-07-28) connection, and modern connections never open that stream.

Neither result is a bug. If Sofia needs a legacy run without the extra `GET`, the legacy-only **Suppress Notification Stream** option in **Server Settings** skips it.